Designer Hana linked her Amplitude account on claude.ai and gets usage numbers when she messages Claude directly. She is puzzled that this doesn't seem to give her whole team analytics answers in their shared channel.

Two different things are involved. A member's own Amplitude connector on claude.ai is separate from the Claude Tag Amplitude connector, and it applies in one-to-one DMs. Claude can also use Hana's personal connector in a channel, but only for her own tasks and only after she allows it.

For the team, an admin adds the Claude Tag Amplitude connector, using either a project API key and secret key or a sign-in as a dedicated Amplitude user. Claude holds that connector for the organization, connects with its own credential rather than a person's, and can use it in every channel where it's on.